**Q: CLI flags change over time, and I've been burned by plugins with stale hardcoded options. How does the Endor Labs Agent Kit keep up? And does it cope with setups beyond a single person at a terminal?**

The setup skill in the Endor Labs Agent Kit plugin for Claude Code fetches current scan options from the Endor Labs documentation. Its marketplace listing says this is done so that the latest flags and capabilities are always available when scanning with endorctl, the Endor Labs CLI. On your second question, the listing states that special handling is included for two cases: multi-tenant environments and non-interactive sessions.